`allowed_domains` names the only hosts that a Claude Managed Agents web tool can reach, while `blocked_domains` names hosts that it cannot reach. Either one goes on the `web_search` or `web_fetch` entry in the `configs` array of `agent_toolset_20260401`, but a single entry never takes both. Lists are per tool, so the two entries can differ:

```json
"configs": [
  { "type": "web_search", "name": "web_search", "enabled": true, "allowed_domains": ["arxiv.org"] },
  { "type": "web_fetch", "name": "web_fetch", "enabled": true, "blocked_domains": ["ads.example.com"] }
]
```